Serving both the shopping agent and the merchant agent takes just one FastAPI process per demo in anthropics/commerce-agents. That process bundles two mock backends, two agent configs (`agent_config.py`), demo-specific routes and presentation extensions, and a merchant router at `/api/merchant`, and it lives in the vertical's `api/` folder. The fixtures loaded by both backends come from `data/`. On the frontend, two Next.js apps layer the vertical's cards, views and tokens over the shared `web-shared` package, and they are named `storefront-web/` and `merchant-web/`.